A school district's release tool prints only "promotion failed" when it cannot switch teachers to a new lesson-planning plugin build. The developer wants messages that say what to do next.

`POST /v1/organizations/plugins/{plugin_id}` in the Claude Enterprise Plugins API, which sets the version members are served, distinguishes these causes:

- `409 scan_pending` or `400 scan_failed`: content scanning is on, and the named version is not one that members can be served.
- `409` with no `error_code`: an upload to the plugin or another served-version change is still in progress. Retry shortly.
- `409 skill_name_taken`: the plugin is in the library marketplace, and the version contains a skill whose name an organization skill now uses. Choose another version, upload one with the skill renamed, or remove the organization skill in claude.ai.

Because three of these share status `409`, the tool should branch on the error code as well.